**Swapping credentials on a copied client**

*My Claude API client uses a key, and I want a copy that uses a token. Must I clear the key first? And what about the base URL?*

No clearing is needed. In Python SDK v2, a credential given to `copy()` or `with_options()` takes the place of the client's own, whatever kind each one is:

```python
token_client = client.with_options(auth_token=token)
```

If the old credential's config or profile supplied a base URL and headers, those leave with it, and the new credential's apply. A base URL that you passed yourself is kept.

TypeScript SDK v1 also replaces the credential in `withOptions`, so the `apiKey: null` that used to accompany the token can go:

```typescript
client.withOptions({ authToken })
```

Both releases use API version `2026-10-21`.